An analyst at a logistics consultancy is building a briefing tool. Her questions rarely resolve in one lookup, because the first finding usually suggests what to check next. She also wants some say over how far the tool goes.

The web search tool on the Anthropic API supports this pattern. As Anthropic described it on May 7, 2025, when the tool launched for Claude 3.7 Sonnet, the upgraded Claude 3.5 Sonnet, and Claude 3.5 Haiku, Claude can operate agentically and conduct multiple progressive searches. Progressive means that earlier results inform later queries, which lets Claude do light research and produce a more comprehensive answer. Behind the scenes, Claude may also refine its queries to deliver a more accurate response.

Developers control the multiple-search behavior by adjusting the `max_uses` parameter, so that is the setting she would change.